# Model calls and telemetry: who sets retention for each

Two streams of data flow out of a self-hosted Claude Managed Agents server, the server that you run yourself together with its database and sandboxes. Different parties govern how long each is kept.

| | Model calls | Telemetry |
| --- | --- | --- |
| Destination | The inference provider, which answers the calls | The places that you configure |
| Retention set by | The terms for that provider | Your log pipeline, collector, and tracing backend |

## Telemetry

Traces and metrics don't exist until you enable them through the standard OpenTelemetry environment variables, and the server sends them only where those variables point. A Prometheus endpoint is another way to expose metrics. The server stores neither kind. Setting `OTEL_LOGS_EXPORTER` to `otlp` sends log lines to your OpenTelemetry collector in addition to standard error, and such lines can identify people.

## Model calls

With the Claude API as provider, your organization's data retention agreement and settings with Anthropic apply. A legacy zero data retention (Legacy ZDR) arrangement, if your organization has one, treats these calls like any other call to the Messages API.

Amazon Bedrock and Claude Models on Google Cloud (Google managed) fall under your organization's agreement with the cloud provider, retention terms included. Microsoft Foundry calls come under Anthropic's data use terms in both of Foundry's hosting options, and Microsoft's terms also apply to your use of Foundry.

A model gateway takes its terms from the provider it sends the calls to. If your gateway forwards to Amazon Bedrock, for example, your agreement with that cloud provider governs the calls.

Whichever route you choose, check the model itself. Some models have their own data retention requirement, which follows them wherever they're offered.